**How to Chunk Markdown Documents by Section for RAG**

This procedure applies to Python developers preparing documents for a Retrieval Augmented Generation (RAG) pipeline with the Claude API, where pieces of text called chunks are retrieved and added to prompts. It uses structure-based chunking, which divides text along its natural structure: headers, paragraphs and sections.

**1. Confirm that the structure is guaranteed.** The method works only when you can count on how the documents are formatted. Well-formatted Markdown files qualify, and results are best when you control the formatting yourself, as with internal company reports. Plenty of real-world documents fail this test, because they arrive as plain text or PDFs with no clear structural markers.

**2. Split on the header marker.** For Markdown, a regular expression that matches a newline followed by `## ` is enough:

```python
import re

def chunk_by_section(document_text):
    pattern = r"\n## "
    return re.split(pattern, document_text)
```

**3. Inspect the output.** A report with an opening line, a Medical Research section and a Software Engineering section under `## ` headers comes back as three chunks. Each section stays whole, which is why this approach produces the cleanest, most meaningful chunks.

**4. Send other documents down a different path.** When step 1 fails, choose by content. Sentence-based chunking, which groups whole sentences, is a good middle ground for most text documents. Size-based chunking, which cuts equal-length strings, is the most reliable fallback and handles any content type, code included.